**Coming from the Messages API, I'm used to describing my functions with JSON Schema. Is there a new format for custom tools in Claude Managed Agents, and when do they fire?**

JSON Schema is what you use here too. Custom tools in Claude Managed Agents (beta) are declared with it, as `{"type": "custom", ...}` entries on the agent.

The timing is what changes. In a Messages API loop, you run a tool between requests after spotting a `tool_use` block in the response. With Managed Agents, your client runs a custom tool when an `agent.custom_tool_use` event arrives on the session's event stream, with no request loop around it. You send the outcome back as `user.custom_tool_result`. Built-in tools need none of this handling, since they run inside the session sandbox automatically.